**Contract and task tools in the InfoTrack plugin for Claude**

According to its Claude marketplace listing, InfoTrack delivers authoritative, source-of-truth data that powers due diligence, conveyancing and compliance workflows directly within Claude. Among the plugin's tools are two groups whose names concern contracts, and a smaller set whose names carry no group prefix.

The first contract group covers preparation and uses the prefix `contract_prep__`. It has four members. Two concern certificates: `contract_prep__get_applicable_certificates` and `contract_prep__order_certificates`. The other two are `contract_prep__create_nsw_contract_orders` and `contract_prep__update_front_pages`.

Review is the subject of the second group, which uses the prefix `contract_review__` and has five members. One begins with the verb "create," namely `contract_review__create-contract-review`. The remaining four begin with "get": `contract_review__get-contract-review-status`, `contract_review__get-contract-review-result`, `contract_review__get-contract-review-report-link` and `contract_review__get-contract-summary`.

The two groups are punctuated differently. After the double underscore, preparation tools join their words with underscores, while review tools join theirs with hyphens:

```
contract_prep__order_certificates
contract_review__get-contract-summary
```

Four further tools stand outside these prefixed groups. Three of them deal with tasks and are called `list_tasks`, `get_task` and `cancel_task`. The first is written in the plural and the other two in the singular. The fourth is `clear_client_reference`. None of these four names contains a double underscore.